**Q: process-letter outputs a PDF, yes?**

A: No. The output specified by the process-letter skill is a Word document (.docx) with professional letter formatting. It includes a firm letterhead placeholder, and the skill also calls for a track changes version for client review. These three items form Step 5, the last step in the workflow. The skill sits in the Investment Banking plugin of Anthropic's GitHub repository anthropics/financial-services and drafts process letters and bid instructions for sell-side M&A processes. Its notes add that the client should review and approve a letter before it is sent.